# Pre-mortem: how a file scanner could lock out every prompt

A team at a Claude Enterprise organization is about to enable file checks (beta) in Inference hooks, which wait for an allow or deny verdict from the organization's AI security server. Their server was written to scan files. Before launch, they imagine the rollout has failed and trace the causes.

**Link 1: the body limit.** **Send file content** is on, and the server rejects large request bodies with HTTP `413`. Each `413` is a failure. A run of large uploads supplies those failures repeatedly.

**Link 2: the shared breaker.** Sustained failures attributable to the server trip the circuit breaker. Files have no breaker of their own: file, prompt and tool call failures count toward the same one, and a trip halts all three kinds of check. Administrators get a notice in the claude.ai notification center.

**Link 3: the fallback.** Anthropic stops sending checks to the server and applies the **Failure handling** choice to every inspected request. The team selected **Block the request**, so users are blocked until the breaker resets, including people who never uploaded anything. Depending on that setting, prompts and files either fail or go uninspected.

**Link 4: the unanswered probe.** Anthropic tests for recovery with a background request, and that request is a prompt. A files-only server that can't give it a valid verdict never triggers the automatic reset.

**Actions before launch**

1. Make the server accept the full request size.
2. If that proves impossible, lower **Largest file size (MB)** until file frames fit within what the server accepts.
3. Add prompt handling that returns a valid verdict, so the recovery test succeeds.
4. Confirm that the **Failure handling** choice is one the organization can live with during a trip.